`betaZodTool`, the beta helper in the Claude API TypeScript SDK that defines a tool from a Zod schema, accepts `eager_input_streaming: true` as an option in `@anthropic-ai/sdk` 0.136.0 and later. That flag streams tool input as it is generated. Releases before 0.136.0 need it added to a spread of the returned tool.

```typescript
// 0.136.0 and later
betaZodTool({ ..., eager_input_streaming: true })

// Before 0.136.0
{ ...betaZodTool({...}), eager_input_streaming: true }
```